Because Hiro's cooking-class web app draws its own interface, it also needs its own buttons for silencing the microphone and turning the camera on or off. He wants each button to flip between the two states.

The Custom Video guide in the partner-built Zoom plugin (Anthropic's knowledge-work-plugins GitHub repository) builds both Zoom Video SDK controls the same way: read the current state from the media stream, then call the opposite action.

```javascript
const stream = client.getMediaStream();

const isMuted = stream.isAudioMuted();
if (isMuted) {
  await stream.unmuteAudio();
} else {
  await stream.muteAudio();
}

const isVideoOn = stream.isCapturingVideo();
if (isVideoOn) {
  await stream.stopVideo();
} else {
  await stream.startVideo();
  await stream.renderVideo(myCanvas, myUserId, 1280, 720, 0, 0, 3);
}
```

The guide puts these in two functions, `toggleMute()` and `toggleVideo()`. Turning the camera on takes two calls: `startVideo()` is followed by `renderVideo()`, which redraws the local video at 1280x720 and quality 3.